`terraform apply` reverts manual edits to Claude Tag settings that Terraform manages. The `anthropic_beta_claude_tag_*` resources in Anthropic's Terraform provider declare the complete settings of a Slack channel or workspace, and the next apply undoes most changes made outside Terraform. Reverting happens after the edit; Claude Tag read-only mode acts earlier and stops most manual edits before they're made. Both behaviors cover most changes, not all. The provider relies on the Claude Tag API, which is in beta and available to Claude Enterprise organizations only.